**What identifies a newly created agent proxy credential?**

*Q: New Claude Code agent proxy credential shows up in the Compliance API feed. Which fields tell me what it is?*

Look at the `ccr_agent_proxy_credential_created` activity (object `CcrAgentProxyCredentialCreated`) returned by `GET /v1/compliance/activities`. It records the creation of a credential, the holder of secrets the agent proxy injects into Claude Code sessions' requests. Four string fields describe it:

- `credential_id`: the new credential, e.g. "apc_01HX...".
- `credential_type`: the kind of credential, e.g. "bearer", "basic", "github_app" or "mtls".
- `display_name`: its display name.
- `profile_id`: the agent proxy profile it belongs to.

The listed `credential_type` values are examples of a string field. The event never includes the secret.